`user_profile.enforcement_action_resolved` is the organization webhook event type (Claude API beta) for an enforcement action ending, either because Anthropic resolves it or because its `expires_at` time passes. An enforcement action is a restriction or ban on a user profile. Its counterpart, `user_profile.enforcement_action_opened`, marks Anthropic opening one. Neither event is delivered, as delivery isn't live, but endpoints can be registered for both and a handler can be written against the published event format.